**Someone on my team keeps saying Claude Managed Agents separates "the brain from the hands." What does that actually mean?**

The phrase is Anthropic's description of the architecture of Claude Managed Agents, its suite of APIs for building and deploying production-grade agents. The harness, which is the part that calls Claude, runs separately from the sandbox, which is where code executes. Connecting the two is the session, an append-only log of every model call, tool call and result. This differs from a common design in which the harness runs inside the same container as the filesystem the agent works on.